**Answering a tool call marked `ask` in an Amazon Bedrock session**

When an `agent.tool_use`, `agent.mcp_tool_use` or `agent.custom_tool_use` event in a Managed Agents session on Amazon Bedrock (beta) has `evaluated_permission` equal to `ask`, the tool execution is pending a decision. The event that supplies the decision is `user.tool_confirmation`. It points to the waiting call by placing that event's id in `tool_use_id`. Approval is `result` set to `allow`, refusal is `result` set to `deny`, and a refusal may add an explanation in `deny_message`.